One chosen design per calendar row is what a business owner must supply before a campaign moves from Canva design generation to copy drafting. When the owner dislikes an option and wants it redone, only that single candidate is generated again. This approval gate is Checkpoint 2 of the canva-creator skill, which ships in Anthropic's small-business plugin in the anthropics/knowledge-work-plugins repository on GitHub.